**A context-limit error after a hook blocked compaction in Claude Code**

Claude Code sometimes compacts automatically to recover after the API has returned a context-limit error. Blocking compaction at that point removes the recovery, so the original error is surfaced and the request in progress fails. A block that comes earlier, when compaction was started proactively ahead of the limit, only causes Claude Code to skip it and carry on with the uncompacted conversation. The hook event that can block in both situations is `PreCompact`.